**I'm building one skill for everything database-related: queries, formatting results, admin work. Reasonable?**

That's probably too much for one skill. Think about the scope of an Agent Skill the way you think about the scope of a function: it should encapsulate a coherent unit of work and compose well with other skills. Querying a database and formatting the results may form one such unit. Once the same skill also covers database administration, it is likely trying to do more than it should. Keep the query-and-format work together and leave administration out of that skill.